Creating collections, updating tests, modifying specs, and working with Git and the filesystem are real Postman operations, and CEO Abhinav Asthana said Postman's assistant connects model reasoning to them. Unlike a generic chatbot bolted onto a developer tool, the assistant works with the whole workspace as context: collections, environments, tests, API history, and the underlying code in native Git and filesystem workflows. Anthropic's case study identifies this full context as the distinguishing trait of Agent Mode.